# Reference: exceptions and workarounds when Claude Code skips its feature-flag fetch

Claude Code gates some features behind flags it fetches from Anthropic. When a session skips that fetch, several features can still be reached under specific conditions, and others can't.

| Feature | How it can still work with fetching off |
| :- | :- |
| Advisor tool | v2.1.300 or later on Claude Platform on AWS or Claude Models on Google Cloud (Anthropic managed), or `CLAUDE_CODE_ENABLE_DEPRECATED_ADVISOR=1` on the Anthropic API |
| Skills from MCP servers | v2.1.347 or later on a cloud provider where an administrator turned them on |
| Automatic sync of claude.ai skills and plugins into terminal sessions | v2.1.341 or later when only `DISABLE_TELEMETRY` or `DO_NOT_TRACK` turned fetching off; other sync requirements apply |
| Publishing a design system as an artifact with `/design-sync` | v2.1.334 or later when `DISABLE_TELEMETRY`, `DO_NOT_TRACK`, or `CLAUDE_CODE_DISABLE_FEATURE_FLAGS` turned fetching off; other `/design-sync` requirements apply |
| PowerShell tool for claude.ai and Console accounts on Windows with Git Bash | `CLAUDE_CODE_USE_POWERSHELL_TOOL=1`; otherwise commands go through Git Bash |

On Windows without Git Bash, the PowerShell tool stays on and needs no variable. To keep the advisor tool on the Anthropic API:

```bash
export CLAUDE_CODE_ENABLE_DEPRECATED_ADVISOR=1
claude
```

MCP tasks are partly limited: they are unavailable from a subagent and outside an interactive terminal session.

The following are simply lost while fetching is off. Claude Code can't use MCP events, run `claude mcp add --web`, or send files to a connector with file transfers in a local session. Another organization's public artifact is out of Claude's reach. A plugin's permissions don't appear in `claude plugin details`, and no permissions warning is shown when a plugin is installed or enabled.